**How to plan an event-driven Zoom integration with the REST API skill**

These steps use the guides in `build-zoom-rest-api-app`, a skill in the partner-built Zoom plugin of `anthropics/knowledge-work-plugins`. The skill recommends webhooks, which deliver events in real time, over polling, which wastes API quota.

1. **Build the receiver.** Follow `examples/webhook-server.md`, an Express.js server with CRC validation and signature verification. The skill's short handler, which omits both checks, looks like this:

```javascript
app.post('/webhook', (req, res) => {
  if (req.body.event === 'meeting.started') {
    handleMeetingStarted(req.body.payload);
  }
  res.status(200).send();
});
```

2. **Tie events to meetings.** `examples/meeting-lifecycle.md` walks through Create → Update → Start → End → Delete with webhook events.

3. **Collect recordings.** `examples/recording-pipeline.md` downloads recordings via webhooks plus the API.

4. **Add other operations as needed.** Two more examples complete the set of five. `examples/user-management.md` covers creating, reading, updating and deleting users, paginated listing and bulk operations. `examples/graphql-queries.md` covers queries, mutations and cursor pagination.

5. **Compare with Zoom's own code.** The skill lists official repositories under github.com/zoom, including `webhook-sample-node.js` (the webhook sample), `websocket-js-sample` (the WebSocket sample) and `rivet-javascript` (the Rivet library). It describes WebSockets as persistent event streaming without public endpoints.

6. **Diagnose failures.** Look up HTTP status codes, Zoom error codes and error response formats in `troubleshooting/common-errors.md`. Turn to `troubleshooting/common-issues.md` for rate limits, token refresh, pagination pitfalls and gotchas.